**Seeing a tool's output mid-loop without executing the tool twice**

While the Anthropic Python SDK's beta tool runner (`client.beta.messages.tool_runner`) is looping, you may want to view what a tool produced, for example the magnified crop from the Claude Cookbook's zoom tool. That output sits in the `tool_result` message that the runner is about to send to Claude. Reading it early causes no second execution, because the runner keeps a cached copy and uses that same copy for its own next step. The call that exposes the message is `generate_tool_call_response()`:

```python
peek = cast(Any, runner.generate_tool_call_response())
```